**Ask how the teams are set up in Claude**

A book publisher with three imprints is buying a manuscript-blurb generator and will pay for its own Claude usage. The vendor can't tell from the org chart whether to set up one customer record or three.

For Linked billing (beta on the Claude API), the org chart isn't what decides it. The record is a user profile in the vendor's organization, and it links to whichever Claude organization the customer selects while approving the vendor's OAuth app. So the vendor asks the publisher how the imprints use Claude organizations:

- If all three work in one shared organization, a single profile serves them all.
- If every imprint has a separate organization, the vendor uses three profiles, one for each.

Guessing wrong matters: selecting an organization already linked to another of the vendor's profiles gets the approval refused with `user_profile_already_linked`.